**Q: I've always treated one API request as one model call. Does that hold when I read tool runner traces?**

It doesn't. A single `anthropic.messages.create` server span in a Claude API OpenTelemetry trace can contain several `anthropic.model_request` spans. When the API runs a tool itself, that tool's span falls between them:

```text
anthropic.messages.create (server)
  anthropic.model_request
  anthropic.tool_use web_search
  anthropic.model_request
```

Custom tools work differently. Once the model asks for one, such as `get_weather`, the request ends. The Messages tool runner, the Anthropic SDK helper that executes your tools, runs it and then sends a new request with the tool result. That request gets its own client and server spans.